**Q: In Asana's API, I take it `due_on` is just a date while `due_at` is a full timestamp? Also, how does formatted text work?**

That's right. The asana-api skill's reference in Anthropic's claude-tag-plugins repository gives `due_on` and `start_on` as dates in `YYYY-MM-DD` form, while `due_at` is an ISO 8601 timestamp. The params `completed_since` and `modified_since` accept ISO 8601 or the literal `now`.

Rich text goes in `html_notes` for tasks and `html_text` for stories, which are a task's comments and system activity. Both fields use Asana's HTML subset, a restricted tag set wrapped in a single `<body>…</body>`. Their plain counterparts, `notes` and `text`, are unformatted.